**Zoom Video SDK on macOS: how does the desktop app know where to get its token?**

It uses the URL stored in `VIDEO_SDK_TOKEN_ENDPOINT`. The macOS Video SDK reference in the partner-built Zoom plugin for Claude, part of the GitHub repository anthropics/knowledge-work-plugins, lists this environment variable as required and describes its use as "Desktop app token fetch URL". The value comes from your own backend deployment config. That sets it apart from the other two required variables, `ZOOM_VIDEO_SDK_KEY` and `ZOOM_VIDEO_SDK_SECRET`, whose values are found in Zoom Marketplace under the Video SDK app's App Credentials.